Hollis has just taken over network administration at an architecture firm. A predecessor's notes mention a list of approved network addresses for the firm's Claude organization, but they don't say what is on it or whether it is switched on.

One call answers both questions. The Claude API's Get IP Allowlist endpoint, among the beta Organization endpoints, is:

```
GET /v1/organizations/ip_allowlist
```

It retrieves the organization's IP allowlist, and it also reports whether that allowlist is enforced. Those are two separate pieces of information, and Hollis needs both: the contents show which ranges are listed, while the enforcement status shows whether the list is being applied.

Reading the list first is also useful before any edit, since the companion call Replace IP Allowlist (`POST /v1/organizations/ip_allowlist`) removes every range that the request leaves out.